Bringing a new hire into a Claude Enterprise organization programmatically means emailing them an invitation with either the `user` role or the `managed` role; no other role can be given at invite time. The expiry time is assigned by the server and comes back as `expires_at` on the returned invite. The Admin API call that does this is `POST /v1/organizations/invites`.